# Design note: cloud credentials within reach of a remote session

An SSH remote session in Claude Desktop on third-party (3P) runs Claude Code on a host as the SSH user. Reviewers of this design should separate two questions: which credential pays for model requests, and which credentials the session's commands can touch.

**Model requests.** Claude Desktop hands the session's credential to the remote engine, except where the host's launcher starts Claude Code or the credential kind needs a sign-in on the host. With a passed credential, the engine makes no model requests with an AWS profile, SSO cache, or instance or container role on the host. The same holds for an Azure CLI sign-in, a managed identity, and Google application default credentials.

**Everything else.** That exclusion covers model requests only. Commands, hooks, and local MCP servers on the host run as the SSH user and may be able to use those credentials. Claude Desktop doesn't add files to that pool, because it copies no AWS, Azure, or Google credential files to the host.

**Sign-in on the host.** In version 20.12914.0 or later, a Linux or macOS host can hold the AWS or Google sign-in itself. Commands that Claude runs there can use the same credentials. A gcloud sign-in carries the user's full set of Google Cloud permissions. An IAM Identity Center sign-in reaches every assigned AWS account and role, not just the profile's role.

**Existing credentials.** After the update to that version, with such a credential kind configured, new sessions use what was already on a host unchanged. Keeping the host off `sshHostAllowlist` prevents this, and so does having a launcher start Claude Code there.